**Escaping, sanitizing and sandboxing eval case text**

Three protections apply before an eval case from a log or ticket is shown as HTML: its text is escaped, sanitized and sandboxed. A page improvised for a single review lets a `<script>` from a ticket run in the reviewer's browser. In the build-eval workflow of the Claude API skill, the component that supplies all three protections is the report builder, whose output is `report.html`. A developer who wants to avoid HTML can show the same cases in a markdown file.